A location scout for a film crew watches an agent shortlist shooting sites, ready to step in if it heads the wrong way. She sees nothing until the end. The system prompt, it turns out, still says "hold all findings for the final response."

An instruction like that holds back the progress updates Claude Sonnet 5.5 writes between tool calls, so it should be deleted first. After that, updates at fixed moments can be requested in the system prompt, for example:

```text
Before your first tool call, write one line on what you're about to do. End with a short recap.
```

Claude Sonnet 5.5 follows requests of this sort. They help most in human-in-the-loop work like the scout's, where a person supervises the agent's progress.